After correcting a wrong verdict on a message, a mail administrator gets curious about what happens if a real email is later reused to test or teach the detection system. At Doppel, the social engineering defense platform, Anthropic's case study describes two safeguards that apply before a real case goes into an eval or a training set. An eval is a test that scores the system against labeled examples. First, a redaction step strips the recipient and other personal details from the case. Second, emails that touch sensitive categories, such as health information or anything about children, are dropped altogether instead of being redacted and kept. The case study presents both steps as part of how Doppel keeps customer data protected.